**The `relay authenticated` log line**

`relay authenticated` appears in the `tunnel-client` log of a Claude Enterprise MCP tunnel when Anthropic has accepted the connect token. On a Docker Compose install, search for it like this:

```bash
docker compose logs tunnel-client | grep -E "relay authenticated|at capacity"
```

In a healthy result, the `relay authenticated` lines list the names of your routes, which are the tunnel's named paths to your servers. The output should contain no `at capacity` line.